**Do I need to download every `SKILL.md` to show a catalog of an MCP server's skills?**

No, the listing is enough. In the Model Context Protocol (MCP) Skills Extension proposal (SEP-2640, Final status, created 2026-04-23), each `skills/list` entry has a `frontmatter` field holding the YAML frontmatter of the skill's `SKILL.md`, rendered verbatim as a JSON object. It includes every field the author wrote, not a curated subset:

```json
"frontmatter": {
  "name": "refunds",
  "description": "Process customer refund requests per company policy",
  "license": "Apache-2.0"
}
```

`name` and `description` are always there, because the Agent Skills specification requires them. Fields such as `license` and `metadata`, and fields added by future revisions of that specification, pass through unchanged. A host can build its whole skill registry from these objects without fetching any `SKILL.md`.